# Troubleshooting: complaints from new Claude Code users

These entries are for a champion, the engineer whom teammates ask for help with Claude Code. The responses follow Anthropic's Claude Code champion kit.

## "It produced an incorrect result."

**What to do:** Give the failure back to Claude. Paste the error message or the failing test into the conversation.

**What to avoid:** Do not simply reword the original request. Supplying the actual failure is far more effective than rephrasing.

## "It does not understand our codebase conventions."

**What to do:** Run `/init`, which generates a `CLAUDE.md` file from the repository.

```
/init
```

Generating the file is only the first step. Open `CLAUDE.md` and add three kinds of information:

- the conventions that the team follows,
- the commands that run the tests,
- any directories that should be avoided.

Having a `CLAUDE.md` file also stops the assistant from re-asking about the team's conventions.

## "What about security and data handling?"

**What to do:** Refer the question to your administrator. The organization's deployment and data-handling policy is already configured, and the administrator is the person to ask about it.

**What to avoid:** Do not improvise an answer. The first two complaints have fixes that a champion can hand over on the spot, but on this one the champion's part is the referral. For a colleague who wants more depth, the follow-up resources are the Security and Data usage pages.